Overlapping text, colliding elements and overcrowded layouts are the problems to guard against in a generated slide deck. Prevention starts in the request: it should include an explicit instruction to look for mistakes, confirm that nothing overlaps and choose font sizes that keep each slide from being overcrowded. These instructions belong in the prompt whenever Claude builds slides in Claude.ai, because formatting errors are possible in what Claude produces.